# Exercise: retiring a Claude Tag Bundle from four places

**Setup.** A Claude Enterprise organization uses the beta Claude Tag API, which only such organizations can use. A Bundle is a named set of access with optional instructions for Claude, and each attachment to a Slack channel or workspace is a Bundle target. You are asked to automate four tasks:

- A: detach Support tools from an ordinary channel
- B: detach Support tools from a channel that an on-call setup manages
- C: detach the on-call setup's own Bundle
- D: trim the contents of a Bundle that the API can't change

**Question 1.** Which tasks can the API perform?

**Question 2.** Task A returns the object below. What should the script verify, and which field identifies the removed attachment?

```json
{
  "type": "bundle_target_deleted",
  "bundle_target_id": "btgt_011CZkZpBv9yQd6wKhAr8MnU1CZkZwPd5fSj8tMxUr3ZcH",
  "id": "btgt_011CZkZpBv9yQd6wKhAr8MnU1CZkZwPd5fSj8tMxUr3ZcH"
}
```

**Answer 1.** Only A. Task B fails the test of place: attachments in a channel or workspace managed by an on-call setup are beyond the API's reach. Task C fails the test of Bundle: the API can't detach, or attach, the Bundle that belongs to an on-call setup. Task D has a manual route, since the contents of Bundles that the API can't change are edited in claude.ai.

**Answer 2.** The `type` value `bundle_target_deleted` confirms that the Bundle target is deleted. Either `bundle_target_id` or `id` identifies it, as both hold the same `btgt_` value. Neither field contains the Bundle's `capp_` ID, so a script that logs which Bundle was detached has to take that from its own request.